A screenwriting feedback service resends certain requests to Claude and attaches a credit to the second attempt. After that logic was placed inside the agent's hosted workspace, the second attempt began failing with status 400 and a message that includes:

```
cannot be redeemed from a sandbox with restricted network access; retry without it
```

This is the error for a Messages API request that redeems a fallback credit from a `limited` cloud sandbox on Claude Managed Agents, a beta using the header `managed-agents-2026-04-01`. The developer has two ways forward. One is to move the call out of the sandbox. The other is to retry without the credit after receiving the 400.

Code built on Claude Code or the Claude Agent SDK gets that retry without the credit automatically. In best-effort mode, the API does not return this 400 error.